**Q: New to the platform. I have a backlog of product descriptions to rewrite with Claude and no deadline before next week. Cheapest sensible route?**

Send them through the Claude Batch API, which is built for work that can wait. It charges 50% less, there is no quality cost, and results come back within 24 hours. That turnaround fits a backlog with days of slack. It doesn't fit a request where a person is waiting on the reply, so sort your jobs by whether a delay of up to 24 hours is acceptable and batch the ones that qualify.